**Spending less for identical output quality**

A Claude workload can sit short of the cost-to-intelligence frontier, paying more than its quality level requires. Caching repeated prompts, trimming unneeded tokens, auditing the prompt against the model in use and batching requests all close that gap without lowering quality. Batching takes 50% off but trades away latency, which rules it out unless results can wait up to 24 hours. On Claude Platform this group of levers is called the free wins.